**Q: I just hooked my warehouse up to Claude and have no idea what's in it. Does the Data Analyst plugin have anything for finding out what tables exist and how big they are?**

Yes. The `/explore-data` skill in the Data Analyst plugin, part of Anthropic's knowledge-work-plugins GitHub repository, includes SQL patterns for discovering schema, meant for use when a data warehouse is connected. There are four of them. Three are written for PostgreSQL: one lists the tables in a schema, one returns column details for a table, and one reports table sizes. The fourth is a general pattern for row counts, run separately against each table:

```sql
SELECT COUNT(*) FROM table_name
```

Here `table_name` stands for the table being counted.